Claude can validate the growth assumptions in a financial model as a follow-up step. The user asks it to research how similar companies actually grew at the same stage, drawing on the firm's portfolio companies or on public comps (comparable public companies). Claude then tells the user whether the forecast is reasonable or too optimistic.